**`tres-request-skill-update`: the feedback skill**

`tres-request-skill-update` is a skill in the TRES Finance plugin for Claude Code. It guides a user through submitting clear, actionable feedback about the plugin, about its individual skills or about the TRES MCP, which supplies the TRES tools the skill calls. The feedback it accepts includes bug reports, feature requests, skill improvements, new skill ideas, MCP issues, workflow friction and positive feedback about what is working well.